Hannah teaches programming and wrote a Claude Code mod that runs a student's script, then asks a model to grade the output. She wants repeatable tests with a fixed script output and a fixed grade.

Tests run with `claude plugin test` supply both through stubs, functions registered with `on` that answer the mod's calls in Claude Code's place. Her mod calls `$.process.run` and `$.model.complete`, and each stub wraps its answer in `value`:

```typescript
const usage = { input_tokens: 10, output_tokens: 5, cache_read_input_tokens: 0, cache_creation_input_tokens: 0 }
on('model.complete', () => ({ value: { isAnswered: true, text: 'PASS', usage } }))
on('process.run', ($, e) => ({ value: { exitCode: 0, stdout: 'hello', stderr: '' } }))
```

The model stub returns `isAnswered`, `text`, and `usage`, and the process stub returns `exitCode`, `stdout`, and `stderr`. Inside the `process.run` stub, `e.argv` is the argument list and `e.init` holds `cwd` and `timeoutMs`, so she can inspect what her mod asked to run.